The Anthropic C# SDK ties the Claude API version to its own major version. Every request to the Claude API uses an API version, and requests sent through this SDK use the one that was current when the installed major version of the `Anthropic` package was released. As an example of the pairing, SDK version 13.0.0 is the first release to use API version `2026-10-21`.